On her phone, a trail-map app's developer gets a blocked-by-policy notice from Claude, retypes the question without the offending line, sends it below the original and is blocked again.

Her Claude Enterprise organization uses Inference hooks, which ask its AI security server for an allow or deny verdict before the model runs. Every request carries the full conversation, so the original message still travels with the corrected copy, and a server that evaluates the whole transcript denies it.

In claude.ai, including Claude Desktop and the mobile apps, the remedy is to edit the denied message, or an earlier one, and not to post a corrected copy as a new message. Attachments need attention when she is back at her laptop: on the web and in Claude Desktop, an edit resends the message's attachments unless she removes them. Starting a new chat also works.